Scheduled agents run every day whether anyone is watching or not, so waste can add up in both cost and reliability, according to Shahboz Ibragimov, who runs the Nakama fleet on Claude Managed Agents as a business development representative for Anthropic in Japan. He named three of the most common mistakes: adding to existing instructions rather than updating them, giving agents more context than their tasks need, and running every job on the biggest model at the highest effort level.